**Q: I clicked Deploy, then Default settings, for a Claude model in Microsoft Foundry. Which infrastructure did I just get, and how would I have picked the other one?**

For a model offered in both hosting options, **Default settings** configures the deployment as Hosted on Azure, meaning an Anthropic-operated service running on Azure infrastructure. The alternative, Hosted on Anthropic, runs on Anthropic infrastructure.

To make the choice yourself in the new Foundry portal (with the **New Foundry** toggle on):

1. On the model card, select **Deploy**, then **Custom settings**.
2. Expand **Model version settings**.
3. Open the **Model version** dropdown menu.
4. Select the version labeled with the hosting option that you want.

The name of the setting hides its role, but **Model version** is what determines the hosting option of a Claude deployment.